An environment variable outranks a number typed into chat, so a plant that has already set, for instance, `MFG_BURDEN_RATE` cannot change its burden rate by stating a new one during setup. The typed figure is left out of the approval draft, is never saved and is not echoed. The user hears, by variable name only, that the variable is set, takes precedence and is the place to make the change. Claude for Manufacturing applies this in step 10 of its `onboarding` skill.